A screenshot of a broken web page can't travel inside a thrown error, because the Claude API rejects error tool results that hold anything other than text. To let the model see the failure, a tool written with the Anthropic TypeScript SDK's beta tool helpers returns the image from its `run` function instead of throwing. Here `takeScreenshot` is the developer's own function:

```typescript
run: async (input) => {
  const result = await takeScreenshot(input.url);
  return [
    { type: "image", source: { type: "base64", data: result.screenshot, media_type: "image/png" } }
  ];
}
```